**Am I right that I shouldn't build a new MCP server on SSE?**

That's right, going by the best practices reference in the mcp-builder skill from Anthropic's anthropics/skills repository. It advises avoiding SSE as a transport for MCP servers because SSE is deprecated in favor of streamable HTTP. The two transports it recommends are streamable HTTP, for remote servers and multi-client scenarios, and stdio, for local integrations and command-line tools. If you were considering SSE for a remote server, streamable HTTP is the replacement to use.